A web developer at a university admissions office has a colleague's authentication server running. He now has to call it from the applicant page and from the staff page, and he needs to know what to send and what comes back.

For the Zoom Cobrowse SDK, the get-started guide in the Zoom plugin for Claude shows the token server's request and response. The request is a POST to the service's base URL with three values in its JSON body:

```javascript
// POST https://YOUR_TOKEN_SERVICE_BASE_URL
{
  "role": 1,           // 1 = customer, 2 = agent
  "userId": "user123",
  "userName": "John Doe"
}

// Response
{
  "token": "eyJhbGciOiJIUzI1NiIs..."
}
```

The `token` field holds the JSON Web Token (JWT). The applicant page sends `role` 1 and the staff page sends `role` 2. These request names differ from the JWT payload's own `role_type`, `user_id` and `user_name`.